**Two Sets of Availability Tools in Calendly for Claude: A Comparison**

Calendly's listing in the Claude marketplace says that users can adjust availability in conversation, alongside booking meetings, sharing scheduling links, and creating and updating Event Types. The listing's tools, the named Calendly operations that it includes, treat availability in two places: one set is named for an Event Type and the other for a user.

| | Event Type availability | User availability |
|---|---|---|
| Prefix | `event_types` | `availability` |
| Schedule listing | `event_types-list_event_type_availability_schedule` | `availability-list_user_availability_schedules` |
| Time listing | `event_types-list_event_type_available_times` | `availability-list_user_busy_times` |
| Get | none listed for availability | `availability-get_user_availability_schedule` |
| Update | `event_types-update_event_type_availability_schedule` | none listed |

Each set has three tools, and the names differ in three ways. The Event Type set refers to available times, while the user set refers to busy times. Only the Event Type set has a tool with "update" in its name; the three user tools are named "list" or "get." The user listing tool also ends in the plural "schedules," whereas the Event Type listing tool ends in the singular "schedule."

The three Event Type availability tools share their prefix with four more general ones. Those are `event_types-list_event_types`, `event_types-get_event_type`, `event_types-create_event_type` and `event_types-update_event_type`, which brings the `event_types` group to seven tools. Two of the seven are update tools, and they are easy to confuse: `event_types-update_event_type` names the Event Type itself, and `event_types-update_event_type_availability_schedule` names its availability schedule.